**Q: Can I pick which model people start with in Claude for Government, and vary it by seat tier?**

Yes. Claude for Government release 2026.10.14.1 added a **Default model** setting to seat tiers, so each tier can have its own default. The same release added an **Always start with the default model** option, which needs Claude Desktop 2.110.0 or later, so confirm your members' app version before you rely on it. If you track configuration changes through the Compliance API, its seat tier create and update activities include both settings.